`CRAWL.md`, which governs the state Medicaid policy crawl in the fraud-detection skill of Anthropic's healthcare plugin, has a "What NOT to do" list of three items. Claude must not download the PDFs in the loop, since that is the job of `fetch-reference.js` once the configs exist. States that require login or registration for manuals are noted as "login-gated" and skipped. No more than 5 minutes should go to one state; if the site is a maze, Claude captures the index URL and a note and moves on.